A long chat history full of Claude's earlier reasoning can be measured with that reasoning included or with it left out, and the model determines which. Some Claude models keep thinking from all prior turns, so thinking blocks from previous assistant turns count as input tokens. Other models keep only the last turn; for them the API removes the older blocks, which are then not counted. Claude's token counting endpoint, `messages/count_tokens`, follows this distinction for the `model` you pass.